**My customer service bot forgets early details once a chat gets really long. Is there an Anthropic example that deals with this?**

Yes. The Claude Cookbook has a recipe called "Session memory compaction," published on January 16, 2026, aimed at exactly this situation. A long-running conversation with Claude can grow past the context limit, and when that happens important information gets lost. The recipe shows how to manage session memory, meaning a compressed record of what matters in the conversation, so the assistant keeps its continuity and quality. Customer service agents are one of the use cases it names, along with coding assistants and creative writing tools, so the pattern carries over to any of those kinds of apps.